In production, a Claude Managed Agent governed by Anthropic's `openshell-policy` quickstart cannot gain network access by asking. When its NVIDIA OpenShell sandbox blocks it, it remains blocked and reports the fact, because proposals are turned off and the reviewer service's only answer is "no". Its starting policy stays frozen unless a reviewed commit, proved in CI, alters it. The dispatcher and audit collector keep running. This phase, concerned with whether the agent is held to what was agreed, is called Run.